AI Fluency for Scientists (beta) on Claude Academy lists three abilities that learners have by the end of the course. The first is getting help analyzing sensitive data without sharing the data. The second is asking for answers that can be checked, with the code, assumptions and sources shown. The third is handing off a whole workflow and testing whether the result can be trusted.